**Sending a Claude Code plugin straight to a colleague**

*Can I just zip my plugin and send it to two coworkers? If I fix a bug later, will their copy pick it up?*

Yes to the first question, no to the second. A Claude Code plugin can be shared with no marketplace (the JSON catalog used to install plugins by name) at all: the only thing you need is the plugin's folder, which you hand over as is or as a `.zip`.

Two limits come with this route. The audience is just the people you send it to. And nothing updates automatically, because each person loads the exact copy they received from you. After your bug fix, your coworkers need the new copy. If you want them to install by name and update with a command, publish through your own marketplace instead.